**Same machine, different filesystems**

A browser in its own container has a filesystem separate from the process running the Claude SDK. That separation follows from the recommended layout for the beta browser toolset in Python and TypeScript: the process holding the API key and conversation stays out of the browser's container, and both the tool runner and `tool_result` (TypeScript: `toolResult`) execute the toolset inside that process. A browser that shares no filesystem with the SDK process this way is handled as a remote browser.